**Q: I assumed I could request stereo L16 audio from Zoom RTMS. Is that fine, and what do the other audio numbers mean?**

A: No, stereo is for OPUS only. The manual WebSocket example in the partner-built Zoom plugin (anthropics/knowledge-work-plugins) defines the audio parameters for the RTMS media handshake as follows. `content_type` is 1=RTP or 2=RAW_AUDIO. `sample_rate` is 0=8kHz, 1=16kHz, 2=32kHz or 3=48kHz. `channel` is 1=Mono or 2=Stereo. `codec` is 1=L16, 2=G.711, 3=G.722 or 4=OPUS. `data_opt` is 1=Mixed or 2=Multi-streams. `send_rate` is the chunk size in milliseconds and must be a multiple of 20. The example requests raw, mixed, mono L16 audio at 16kHz in 20 ms chunks:

```javascript
{
  content_type: 2,
  sample_rate: 1,
  channel: 1,
  codec: 1,
  data_opt: 1,
  send_rate: 20
}
```